**`web_search_tool_result_error` codes**

`web_search_tool_result_error` is the object that the beta Claude Messages API (`POST /v1/messages`) places in the `content` of a `web_search_tool_result` block when a web search fails. Its `error_code` field takes one of six values:

- `invalid_tool_input`
- `unavailable`
- `max_uses_exceeded`
- `too_many_requests`
- `query_too_long`
- `request_too_large`

```json
{"type": "web_search_tool_result_error", "error_code": "query_too_long"}
```